While preparing separate staging and production deployments of a company's video-consultation app, a DevOps engineer is deciding which settings must be present and which can be left blank. One line in the template gives the root address of the app's backend. That line is `VIDEO_SDK_BASE_URL`, and the Video SDK environment variable reference in the Zoom plugin, a partner-built Claude plugin in Anthropic's knowledge-work-plugins repository, marks it as optional. It gives the base URL for the app backend, and the reference says to set it to the deployed environment, so each deployment would carry its own address if the variable is used:

```bash
VIDEO_SDK_BASE_URL="your_backend_base_url"
```

The required variables in the same reference are `ZOOM_VIDEO_SDK_KEY`, `ZOOM_VIDEO_SDK_SECRET` (server only) and `VIDEO_SDK_TOKEN_ENDPOINT`.